**`auth` functions, middleware, and custom headers: restoring `X-Api-Key` by SDK**

An `auth` function, a middleware, and a hand-set header all serve one goal: delivering `X-Api-Key` to a proxy or gateway after the Anthropic SDKs move to Claude API version `2026-10-21`, which sends keys in `Authorization`.

| SDK | Mechanism | Technique |
|---|---|---|
| Python | `auth` function on the HTTP client | Move the key back |
| PHP | middleware | Move the key back |
| Ruby | middleware | Move the key back |
| TypeScript | `defaultHeaders` | Set the header |
| C# | `ExtraHeaders` | Set the header |
| Go | `option.WithHeader` | Set the header |
| Java | `putHeader` | Set the header |